Gaps appear in the activity log of an escape-room chain's puzzle-writing assistant. The PHP code submits the brief, then starts listening, and the agent's earliest steps are absent from what it prints.

The order of those two calls explains the gaps. A Claude Managed Agents session event stream delivers only events that occur after it opens. The rule called "stream-first" follows from this: open the stream before sending the `user.message` event that gives the agent its task. In the PHP SDK, `streamStream()` comes ahead of `events->send()`.

```php
// 1. Open the stream
$stream = $client->beta->sessions->events->streamStream(
    $session->id,
    requestOptions: ['transporter' => new GuzzleHttp\Client(['stream' => true])],
);

// 2. Then send the task
$client->beta->sessions->events->send(
    $session->id,
    events: [
        [
            'type' => 'user.message',
            'content' => [['type' => 'text', 'text' => 'Outline three lighthouse riddles']],
        ],
    ],
);
```

The streaming Guzzle transporter in step 1 is required, since the default buffered client never returns for this stream.